A language school has an agent draft practice quizzes, and the Ruby script behind it checks for progress with a loop that sleeps and asks again. The teacher who uses it wants to watch the work arrive as it happens.

Claude Managed Agents streams a session's events over SSE (server-sent events). The Ruby SDK, where Managed Agents lives under `client.beta`, opens that stream with `stream_events` and reads it with `each`. Order matters: the stream delivers only events that occur after it opens, so it has to exist before the `user.message` goes out.

```ruby
stream = client.beta.sessions.events.stream_events(session.id)

client.beta.sessions.events.send_(
  session.id,
  events: [{
    type: "user.message",
    content: [{type: "text", text: "Draft ten questions on the past tense"}]
  }]
)

stream.each do |event|
  puts event.type
end
```

The method is spelled `send_`, with a trailing underscore, so that it does not shadow Ruby's `Kernel#send`.